**Which parts of my Claude requests are actually worth caching? Should I just cache everything?**

Be selective. Prompt caching, which lets Claude store processed content and reuse it on later requests, is most valuable when your application sends identical content over and over. Three kinds of content commonly repeat: tool schemas, system prompts and message histories.

Tool schemas and system prompts that stay stable across many requests are the ideal candidates. Dynamic content that changes frequently won't benefit, because the cache only matches identical content and a single changed character invalidates the entry. A fixed system prompt that describes your assistant's role suits caching well, while text that your code rewrites on each call does not.